Alejandro is an Owner at a logistics firm and is bringing Claude into the company's Slack. He wanted the support team to try it first. His rough plan was to switch it on quietly and ask everyone else to hold off, which he doubted would work.

Claude Tag, which lets people tag Claude in Slack, has a setup choice for this. In the Claude Code 2.1.359 release of January 5, 2027, Claude Tag added a "Who can tag Claude" choice to the launch step of Claude Tag setup for Slack. It exists so Owners can limit who can use Claude before it goes live. Alejandro works through setup, reaches the launch step, and sets "Who can tag Claude" there. The limit is then decided ahead of launch instead of relying on a polite request to his colleagues.